**Does `ultracode: true` still force `xhigh` effort?**

*I remember the `ultracode` setting in Claude Code pinning sessions at `xhigh`, and an effort cap killing it. Still true?*

Only before v2.1.284. In those versions, `ultracode: true` ran the session at `xhigh` effort, and an effort cap lower than `xhigh` kept ultracode off.

From Claude Code v2.1.284 onward, the key leaves effort alone. Ultracode, where Claude plans a workflow for each substantive task, runs at whatever level the session uses. That level comes from `effortLevel`, `modelSettings` and the other effort sources. A cap such as `maxEffortLevel` lowers the level but no longer switches ultracode off. Your model must still support `xhigh`, and dynamic workflows must be enabled for you. The `--effort ultracode` flag is different: it runs that one session at `xhigh`.